**Worked example: a nightly report agent through a maintenance week**

A team wants a Claude Managed Agents agent to write a report every night. They use a scheduled deployment, the beta resource that runs an agent on a recurring cron schedule and creates a session at each firing. All requests carry `anthropic-beta: managed-agents-2026-04-01`.

**Setup.** The team calls `POST /v1/deployments` (CreateDeployment) and gets an ID starting with `depl_`. From then on, one session starts each night.

**Monday.** The data that the report reads is under maintenance, and the team pauses the deployment. They also adjust its configuration with UpdateDeployment:

```
POST /v1/deployments/{deployment_id}
```

**Wednesday.** To try the new configuration without restarting the schedule, they trigger the agent by hand:

```
POST /v1/deployments/{deployment_id}/run
```

RunDeployment is accepted on a paused deployment. The run begins at once and is marked `trigger_context.type: "manual"`.

**Friday afternoon.** Maintenance ends, and they resume:

```
POST /v1/deployments/{deployment_id}/unpause
```

The next session from the schedule starts Friday night, the next occurrence. The four nights from Monday to Thursday are not replayed, because UnpauseDeployment does no backfill. A team that wanted a report before Friday night would call `run` again.

**Months later.** The report is retired, and they call `POST /v1/deployments/{deployment_id}/archive`. ArchiveDeployment ends the schedule and makes the deployment immutable, with no way back. Had they archived on Monday instead of pausing, they could neither have edited the configuration afterward nor resumed on Friday.